Hana leads a small operations team at a translation agency. A junior teammate has looked over messages that Anthropic flagged and asks, "Can I send our answer now and fix it later if you disagree?"

The answer is no. In the Claude platform's beta Compliance API, a conclusion on a review case goes through the Respond to Review Case endpoint:

```
POST /v1/compliance/review/cases/{case_id}/respond
```

Sending a response closes the case, and a closed case can't be reopened. There is no path back to the open state once the call has gone through. Hana therefore asks her teammate to bring the draft conclusion to her first. Only when they agree does anyone make the request, with the case's identifier in place of `{case_id}`.